`OutboundWebIdentityFederationDisabledException` coming back from AWS STS `GetWebIdentityToken` points to one account-level flag. During Claude API Workload Identity Federation (WIF), it means **Outbound web identity federation** has not been enabled for the AWS account, and that flag starts out off. An administrator can switch it on in the AWS console under **IAM > Account settings**, or with Python's boto3:

```bash
python3 -c "import boto3; boto3.client('iam').enable_outbound_web_identity_federation()"
```